**Q: I haven't hooked up anything that Claude could search for company context. What happens when I customize a plugin in that situation?**

The cowork-plugin-customizer skill in Anthropic's knowledge-work-plugins repository has an instruction for this case in its `search-strategies.md` reference. The file's query patterns are written for knowledge MCPs, the connections searched to gather organizational context. If no knowledge MCPs are configured, the reference tells Claude to skip automatic discovery and proceed directly to AskUserQuestion, the tool for putting questions to the user, for all categories.

The categories in that file include tool names (source control, project management, chat, analytics, design and CRM) and organization values (workspace/project IDs, team conventions, and channel/team names).